**Q: The EDEN by Basecamp Research connector only does antibiotic design, right? Nothing on the vaccine side?**

No, it covers vaccines too. The EDEN by Basecamp Research connector gives Claude access to two capabilities of EDEN, Basecamp Research's biological foundation model. The first is antibiotic design, named EDEN-AMP, which generates novel antimicrobial peptide candidates. The second is vaccine target prioritisation, named EDEN-Immunogenicity, which predicts the probability that a protein-coding antigen will trigger an immune response. A researcher interested in vaccine targets would therefore use EDEN-Immunogenicity, while one looking for antibiotic candidates would use EDEN-AMP. Both capabilities are for research use only.